Claude Tag Bundle rules and limits cover three areas: attachment rules, text rules, and the Bundles that can't be changed through the API. A Bundle is a named set of access with optional instructions for Claude, and attachments connect it to Slack channels or workspaces. Code that manages Bundles with the Claude Tag API, a beta for Claude Enterprise organizations only, operates within all three.